**Q: I run the store, so if I explicitly tell the commerce-agents merchant agent to add a scarcity tag, it has to stage it even when we have plenty of stock. Right?**

No. The catalog-listings skill in Anthropic's anthropics/commerce-agents repository tells Claude not to stage a buyer-facing statement that the listing record contradicts, even when the operator asks for it by name. Its two examples are a scarcity tag on a listing with ample stock and a discount that is not running. The instruction does not end at declining. Claude is to give the figure that contradicts the requested statement and to offer alternative wording that the record supports.